Wholesale customers of a coffee roaster ask a Python bot about order totals. It runs on Claude Sonnet 4.6 with a fixed reasoning budget, and the developer needs Claude to reason between function calls but can't tell where the opt-in flag goes.

The feature is interleaved thinking. With manual extended thinking, the legacy `budget_tokens` mode, it requires the `interleaved-thinking-2025-05-14` beta header. The Anthropic Python SDK sends that header through the beta client, `client.beta.messages.create`, in the `betas` list:

```python
import anthropic

client = anthropic.Anthropic()

calculator_tool = {
    "name": "calculator",
    "description": "Perform arithmetic calculations.",
    "input_schema": {
        "type": "object",
        "properties": {"expression": {"type": "string"}},
        "required": ["expression"],
    },
}

response = client.beta.messages.create(
    model="claude-sonnet-4-6",
    max_tokens=16000,
    thinking={"type": "enabled", "budget_tokens": 10000},
    tools=[calculator_tool],
    messages=[{"role": "user", "content": "What do 150 bags at $50 each come to?"}],
    betas=["interleaved-thinking-2025-05-14"],
)
```

On Claude Sonnet 4.6 the header is deprecated. That model also supports adaptive thinking, `thinking={"type": "adaptive"}`, which interleaves automatically.